**Can someone paste a working curl for promoting a service account to workspace admin?**

This calls the Claude API's beta Update Service Account Workspace Member endpoint:

```bash
curl https://api.anthropic.com/v1/organizations/workspaces/$WORKSPACE_ID/service_accounts/$SERVICE_ACCOUNT_ID \
    -H 'Content-Type: application/json' \
    -H 'anthropic-version: 2026-10-21' \
    -H "Authorization: Bearer $ANTHROPIC_API_KEY" \
    -d '{
          "workspace_role": "workspace_admin"
        }'
```

Set `WORKSPACE_ID` and `SERVICE_ACCOUNT_ID` to your own IDs. Despite its name, the `$ANTHROPIC_API_KEY` variable must hold an OAuth access token with the `org:admin` scope, from `ant auth login --scope org:admin` or a workload identity federation rule. An Admin API key is not accepted. The call replaces the account's current role with `"workspace_admin"` and works only for explicit memberships.